A consultant writing a small HTTP client for a school district's Claude administration is sorting request headers into "must send" and "may send". She reaches the call that removes a spending cap and needs to know where the API version header belongs.

On the Claude API's Delete Spend Limit endpoint (`DELETE /v1/organizations/spend_limits/{spend_limit_id}`, a beta organization endpoint), `anthropic-version` is an optional string header. It goes in her "may send" column. If she chooses to include it, the reference example uses the value `2026-10-21`:

```bash
curl https://api.anthropic.com/v1/organizations/spend_limits/$SPEND_LIMIT_ID \
    -X DELETE \
    -H 'anthropic-version: 2026-10-21' \
    -H "Authorization: Bearer $ANTHROPIC_API_KEY"
```

The call deletes a per-user override in Claude Enterprise. In Claude Console it deletes organization or workspace limits, an early access preview, but never the `usage_tier` limit.